# Pattern: one token record per customer when many workers call the Claude API

**Problem.** An app uses linked billing (beta, Claude API) and sends requests with each customer's OAuth access token so that the customer's Claude organization pays. Several workers each cache the token. One worker refreshes it, and the others begin failing with 401 `authentication_error`.

**Why it happens.** Refreshing the OAuth tokens revokes the access token that came before. Workers that hold the old copy are refused, and `error.message` may say "revoked". That word alone doesn't prove that the connection, the record tying the customer's organization to your user profile, has ended.

**Solution.** Keep a single shared record of each customer's tokens, write every refresh result to it, and have workers read it again after a 401. The Python below is application logic whose names all belong to the app:

```python
def next_step(sent_token, newest_token, unlinked, has_refresh_token, refresh_error):
    if unlinked:
        return "link again"
    if sent_token != newest_token:
        return "resend with the newest access token"
    if not has_refresh_token or refresh_error == "invalid_grant":
        return "link again"
    return "refresh the OAuth tokens, then resend"
```

Linking again is reserved for three situations: the profile shows **Unlinked**, you hold no refresh token for the customer, or the refresh returns `invalid_grant`. Every other 401, including one for a token that simply expired, is handled by resending with the newest token or by refreshing.

**Consequence to plan for.** When a connection really has ended, workers may disagree about the symptom. Each request with that connection's token can receive the 401 or a 403 `user_profile_billing_not_authorized`, and neither reliably comes first. Code that waits for one particular status before it checks the customer's profile can miss the change.